Mateo writes simulation code on a university server that he opens from VS Code over SSH. His Claude Code conversations run for days, and reopening one meant a wait before it had fully loaded. He had begun starting new conversations just to avoid the delay.

An update targeted that wait. In Claude Code 2.1.334 (December 1, 2026), long conversations in Claude Code for VS Code were made to finish loading faster in remote windows, which covers SSH, WSL and containers.

Two conditions came with the improvement: it applied on Pro and Max plans, and with no mods installed. Mateo is on Pro and has no mods, so his SSH window qualifies. A labmate on the same server who has installed a mod falls outside the stated conditions, and so does anyone on another plan.